**Q: Is there a way for Claude to check which permissions the local Microsoft 365 connector really has for my account? Also, can it look up a colleague's phone number?**

Both are covered by read tools in the local Microsoft 365 connector for Claude Desktop. `get_granted_scopes` lists the scopes (Microsoft Graph permissions) that Microsoft Entra grants the connector for the signed-in user. For a colleague, `search_people` searches by name or email address and returns contact details, but it needs the `People.Read` scope, which isn't part of the standard read set. Your own details come from a third tool, `get_me`, which returns the signed-in user's profile.